Customers who want to run agents in their own environment can do so with self-hosted Claude Managed Agents, which Anthropic listed as being in private beta in its announcement of the Amazon Bedrock public preview. Those who want Anthropic to run the infrastructure can use Claude Managed Agents on the native Claude Platform. Both exist in addition to the two ways of running the product through AWS.